User profiles are a Claude Platform feature for organizations that send Claude API requests on behalf of end customers. With a user profile for each end customer, Anthropic can tell that customer's traffic apart from your own usage and from the traffic of your other customers. A safety enforcement action, such as a restriction or a ban, can then be applied to that single user profile instead of to your entire organization. Neither creating nor using a user profile requires you to give Anthropic identifying information about the end customer.